**When streamed tool arguments come out as broken JSON, why not just send Claude an `is_error` tool result and let it try again? That's how I'd report any other tool failure.**

That route is closed in this case. An `is_error` result has to answer a specific call, identified by its `tool_use_id`. When the beta tool runner in the Claude TypeScript SDK, running with `stream: true`, hits tool-input JSON that it cannot parse at all, the `tool_use` block never completed. There is therefore no `tool_use_id` to reply to.

Re-issue the turn instead. Catch the rejection from the `for await` loop and create a new runner with `client.beta.messages.toolRunner({ ...runner.params })`. The failed turn was never appended to `runner.params`, and tool calls that already completed are not re-run. Rethrow API errors and limit consecutive retries.